`page` tokens age differently on two Compliance API endpoints for local sessions, which run on users' machines. On the messages endpoint, cursors expire 24 hours after the walk's first page. On the list endpoint, a token older than 24 hours is still accepted, but it is re-evaluated against the current retention boundary, so a parked walk can skip sessions. When you retry on a later run after a 503, restart either kind of walk without `page`.